A high school teacher on the Claude Free plan has heard she can teach Claude her own way of building lesson materials, and she is about to spend a weekend writing an elaborate package with no idea how such things behave. The feature is skills, available on Free, Pro, Max, Ultra, Team and Enterprise plans with code execution enabled. Anthropic's recommended practice is to start simple: work with its pre-built skills first, learn from them how skills operate, and create custom ones afterward. She turns on Code execution and file creation in Settings > Capabilities, then asks Claude for a PowerPoint presentation, a Word document or an Excel spreadsheet. Claude applies the matching built-in skill automatically. Having seen that in action, she can move on to uploading her own skill in Customize > Skills.